# Migration guide for authors of Claude Code plugins, skills and hooks

Authors who extend Claude Code met five changes in version 2.1.354 (December 21, 2026).

**Model family in skills and commands.** On Amazon Bedrock, Google Cloud's Agent Platform and Microsoft Foundry, a skill or command that names a family started following the session:

```yaml
model: sonnet
```

The values `opus`, `sonnet` and `haiku` each resolved to the session's version of that family, so users on different versions run the same skill on different models.

**Distribution through npm.** Plugins installed from npm began requiring npm 7 or later. Tell users who wrap `npm` in their own script that the wrapper must pass on `NODE_OPTIONS` and remain in the same folder.

**Subagent output checks.** Anything built on the 2.1.353 feature that let a `SubagentStop` hook block structured output, or read it in `last_assistant_message`, needs rewriting, since the feature was reverted. Move the logic to a `PreToolUse` hook on `StructuredOutput`.

**Failure handling in hooks.** When its server restarted or its connection kept dropping, an `mcp_tool` hook began retrying where it had blocked, and so may run twice. Add `"onFailure": "block"` if a failed retry should block. Separately, a managed `PostToolUse` hook lost the ability to convert a failed tool call into a success: the call stays an error even when the hook rewrites its output.

**Help with the new models.** The `/claude-api` skill was refreshed for Claude Opus 5.6 and Sonnet 5.6 with guidance on migration and prompting. On Linux, WSL and macOS it also started offering to install the `ant` CLI in one line.